Findings that Code Review marks **Important** are the Code Review findings that PR Steward takes up on a GitHub pull request. When the finding comes from some other review bot, lint findings and bugs are what it works on. Code Review and PR Steward are both Claude Ship agents. PR Steward, the one that pushes fixes, is a public beta feature for Claude organizations on a Team or Enterprise plan.